# Making room in a long Claude Code conversation

All afternoon, Mateo has been migrating a database schema with Claude Code, and the conversation has grown long enough that space is running short. The job is only half done. Wiping everything would mean re-explaining each decision.

The `/compact [instructions]` command frees up context, the material Claude holds in its context window, by summarizing the conversation so far. Mateo stays in the same conversation afterward. He can run it bare, or pass focus instructions that tell Claude what the summary should concentrate on:

```
/compact focus on the schema decisions and the tables still to migrate
```

The alternative, `/clear`, starts a new conversation with empty context. That suits a switch to unrelated work. To free context while continuing the same conversation, as Mateo needs to, Claude Code's command is `/compact` rather than `/clear`.